**Hearing a Claude Code mod's theme sound**

Listening to the `sound` that a mod passes to `$.theme.set` takes a few steps in the Claude Desktop app, with Claude Code v2.1.329 or later. Place the mod's folder in `~/.claude/skills/` so that it loads at session start. Open the Code tab and send a message, which begins a local session. Then look at the session's title bar: a blue icon means audio is on, and a crossed-out one needs a click. Volume and the background noise are adjusted from the adjoining menu. That control is the speaker button.